**New to this: how do I actually get an Asana AI Teammate to start working on something?**

There are three ways. You can assign it a task, @mention it in a comment, or set it off through a workflow rule. An AI Teammate, Asana's Claude-powered agent, holds its own Asana account the way a human colleague does. Arnab Bose, Asana's Chief Product Officer, told Anthropic that the experience is designed to feel like adding a team member who is fully onboarded on Day 1. He also said AI Teammates "don't generate and disappear": they work inside the project structure, permissions and workflows that the team already has in place.